**Q: A product has a promotion next month. How is the StockPilot agent supposed to estimate the bump, especially if we've never promoted that item before?**

The `forecasting` skill in Anthropic's StockPilot workshop calls promos "the most common cause of under-ordering". When `promo_next_month=1` or the task mentions a promo, it says not to rely on the rolling mean alone, because that figure reflects pre-promo demand. The instruction is to find a historical analog, meaning a comparable promo on the same SKU in the last 12 months, and use that uplift. Where no analog exists, the forecaster subagent should report a confidence well under 0.6 and set:

```
flags: ["promo_uplift_uncertain"]
```